**Zapier plugin for Claude: it's only for building full automations, right? No single tasks?**

No, it handles both, according to its listing in the Claude marketplace. The Zapier plugin's description reads, "Run one-off actions or build automations with triggers and actions." A one-off action is a single operation that you run once. An automation is made of triggers and actions, where a trigger is the event that starts the automation and an action is the step that it then performs. You can therefore use the Zapier plugin to execute one action on its own, or to set up an automation that pairs triggers with actions.